# How to check which components a server tool could replace

In the Claude API, a server tool runs on Anthropic's infrastructure and needs no handler code, while a client tool is executed by your application. Walk through an existing integration with these steps. Server tools can add usage-based charges; web search, for example, is charged for each search performed.

1. **List the code that reads the web.** If it looks up information newer than Claude's knowledge cutoff, the web search tool covers that need and returns cited sources. If it downloads particular pages or PDF documents in full, the web fetch tool matches. Keep your own code when Claude has to navigate and interact with pages in your browser environment: that is the browser use tool, and your application runs its calls.

2. **List the code that runs commands.** Data analysis and file generation fit the code execution tool, which runs Python and Bash in a sandboxed container on the server side. Shell commands that your application should execute itself fit the bash tool, a client tool whose session persists and maintains state.

3. **Look for a separate MCP client.** When its only job is reaching remote Model Context Protocol (MCP) servers, the MCP connector does that from the Messages API with no such client.

4. **Count your tool definitions.** A catalog in the thousands calls for the tool search tool, a server tool through which Claude discovers tools and loads them on demand.

5. **Test mixed turns.** Server tool results normally come back directly. The exception arises when Claude calls one in the same group of parallel tool calls as a client tool.